Two Claude models share the work in a circuit-board inspection service, one on the standard resolution tier and one on the high-resolution tier. Defect markers from the second model drift away from the solder joints, and nothing logs an error.

The Claude API resizes an oversized image to the called model's edge limit and visual-token limit, and Claude's coordinates refer to that resized image. Rescaling code must therefore receive the limits of the tier that answered. The wrong tier's limits yield wrong resized dimensions and silently shift every coordinate. In Python:

```python
import math

def resized_size(width, height, max_edge=1568, max_tokens=1568):
    def fits(w, h):
        cols, rows = math.ceil(w / 28), math.ceil(h / 28)
        return cols * 28 <= max_edge and rows * 28 <= max_edge and cols * rows <= max_tokens

    if fits(width, height):
        return (width, height)
    if height > width:
        resized_h, resized_w = resized_size(height, width, max_edge, max_tokens)
        return (resized_w, resized_h)
    aspect_ratio = width / height
    lo, hi = 1, width
    while lo + 1 < hi:
        mid = (lo + hi) // 2
        if fits(mid, max(round(mid / aspect_ratio), 1)):
            lo = mid
        else:
            hi = mid
    return (lo, max(round(lo / aspect_ratio), 1))

standard = resized_size(width, height)  # max_edge=1568, max_tokens=1568
high_res = resized_size(width, height, max_edge=2576, max_tokens=4784)
```

The defaults are the standard tier's values, so requests served by the high-resolution model must pass 2576 and 4784 explicitly.